The `standup` command of the Slack plugin in anthropics/knowledge-work-plugins tells Claude to review the Slack messages it has found and categorize them into three standup themes. "What I worked on" holds topics, projects or tasks the user discussed or contributed to. "What I'm working on next" holds any mentions of upcoming work, plans or follow-ups. The third theme is "Blockers".